**Tracking progress with one array of todos (TypeScript Agent SDK)**

A progress list that arrives as a single array, with each entry marked pending, in progress or completed, comes from the `TodoWrite` tool of the Claude Agent SDK for TypeScript. All three item fields are required: `content` and `activeForm` are strings, and `status` takes one of three values. An input matching `TodoWriteInput` looks like this:

```json
{
  "todos": [
    { "content": "Run tests", "status": "in_progress", "activeForm": "Running tests" }
  ]
}
```

This tool replaces the four Task tools when you set `CLAUDE_CODE_ENABLE_TASKS=0`. On models other than Claude Opus 4.7, Claude Sonnet 4.6, Claude Haiku 4.5 and earlier ones, it requires opting in (SDK v0.3.268 and later).